The Lumonic plugin in the Claude marketplace provides three reporting tools and two team tools:

```
reporting_entity_status
reporting_period_summary
reporting_reminder_targets
users_list_cluster_team
users_list_entity_team
```

The reporting tools begin with `reporting_`, and the team tools begin with `users_list_`. Summarizing reporting status and identifying missing submissions are among the uses that Lumonic's listing gives for the plugin, within the data available to the authenticated user.